Starting Claude 2.1's response with "Here is the most relevant sentence in the context:" works, Anthropic explained in December 2023, by directing the model to look for relevant sentences first. Doing so overrides its reluctance to answer from a single sentence, especially one that appears out of place in a longer document. Anthropic found that the technique produced very different outcomes in cases where Claude 2.1 was capable of giving an answer but hesitant to give it.